SK Telecom (SKT) integrated its in-house RAG model with Claude for end-to-end retrieval-augmented generation, which is what RAG stands for. Eric Davis, Head of AI Tech Collaboration Group at SKT, called the result "a killer combination." According to Anthropic's case study, the integration boosted the performance of SKT's Telco LLM from 3.3 to over 4.3.